**Q: Am I right that Claude for Legal treats classifying a proposed AI use case and assessing its impact as two separate agents?**

Yes. Both sit in the `ai-governance-legal` plugin of Anthropic's Claude for Legal, each with its own command. The AI Use Case Triager classifies proposed AI use cases against your registry. The AI Impact Assessor runs an AIA, an AI impact assessment, across the regimes in scope.

```
/ai-governance-legal:use-case-triage
/ai-governance-legal:aia-generation
```

The plugin prefix matters for the first command. The `privacy-legal` plugin has its own `/privacy-legal:use-case-triage`, which runs a different agent, the Privacy Triager. The results of both AI governance agents are drafts for attorney review.